**Q:** Linked billing button: what goes in `href`?

**A:** The path of the route on your own back end that starts the approval. With Claude Platform OAuth (beta), the "Link your Claude organization" button links into your application, and Anthropic's sample names that route `/claude/billing/link`:

```html
<a class="claude-button" href="/claude/billing/link">
  <!-- inline Claude logo SVG -->
  Link your Claude organization
</a>
```

If your approval-starting route has another path, put that path in the `href`. It is a different target from the sign-in button's, which points to the route that starts the sign-in (`/auth/claude` in the sample). As prerelease software, Claude Platform OAuth can change its endpoints, parameters and behavior, and it might not be suitable for production use.